# Code review: MCP server dicts for the Python Agent SDK

A pull request adds four MCP server configurations to an application built on the Python Agent SDK. Here `my_server` is an `mcp.server.Server` object that the team wrote.

```python
files = {"command": "python", "args": "server.py --verbose"}
search = {"url": "https://example.com/mcp"}
orders = {"type": "sdk", "instance": my_server}
shared = {"type": "claudeai-proxy", "url": "https://example.com/proxy", "id": "abc"}
```

**`files`.** Leaving out `type` is allowed, since `McpStdioServerConfig` treats `"stdio"` as optional for backwards compatibility and requires only `command`. The problem is `args`, which is typed `list[str]`. The optional `env` key, if added later, must map strings to strings.

**`search`.** A URL alone is incomplete. `McpSSEServerConfig` and `McpHttpServerConfig` both require `type` next to `url`, with the value `"sse"` or `"http"` respectively. Their `headers` dict is optional and holds strings.

**`orders`.** To supply your own server object as an in-process server, set all three `McpSdkServerConfig` fields. The `type` and `instance` values are right, but `name` is missing.

**`shared`.** Remove this one. It was copied from the output of `get_mcp_status()`, whose `McpServerStatusConfig` union covers the stdio, SSE, HTTP and SDK variants and adds `McpClaudeAIProxyServerConfig` for servers proxied through claude.ai. The keys `type`, `url` and `id` match that shape, but the variant is output-only.

The corrected version assumes that the search server uses the HTTP transport:

```python
files = {"command": "python", "args": ["server.py", "--verbose"]}
search = {"type": "http", "url": "https://example.com/mcp"}
orders = {"type": "sdk", "name": "orders", "instance": my_server}
```